**Hook `"allow"` decisions and deny rules in Claude Code**

An `"allow"` decision is what a Claude Code hook returns to approve a tool call. Hooks are user-defined handlers, such as shell commands, that Claude Code runs at specific points in its lifecycle. When the hook is defined in a settings file or in a plugin's `hooks/hooks.json`, its approval has a ceiling: it can't loosen restrictions past what the permission rules allow. A deny rule from settings still applies to the call, even though the hook returned `"allow"` for it.